Push notifications for a food-truck locator are one line long, so the developer trimmed token use on Claude Opus 5 by switching reasoning off with `model="claude-opus-5"` and `thinking={"type": "disabled"}`. She wants the same thrift after upgrading.

On Claude Opus 5.6 thinking is always on, and a Messages API request that disables it returns a 400 error. The replacement is a lower effort level, the setting that controls how much the model thinks. In Python, she changes the model ID, removes the `thinking` argument and adds `output_config`:

```python
client.messages.create(
    model="claude-opus-5-6",
    max_tokens=16000,
    output_config={"effort": "low"},
    messages=[{"role": "user", "content": "..."}],
)
```

`low` is the lowest of the five levels. Without `output_config`, Claude Opus 5.6 would run at its default of `medium`. Low effort minimizes thinking but doesn't turn it off.